**Q: My MCP tool is one long step with no milestones, about 12 minutes of waiting on an install. There's nothing to report as "finished", so how do I keep Claude Code waiting?**

Reporting after each finished part suits work with short parts. When a single part takes several minutes, send progress updates while the tool waits. With the MCP Python SDK, where `ctx` is the tool's `Context` parameter, this loop reports every 30 seconds:

```python
import asyncio

# Inside install_on_tablets:
await start_install(version)  # start the installation
seconds = 0
while not await install_finished():  # check whether it's done
    await asyncio.sleep(30)  # wait 30 seconds
    seconds += 30
    await ctx.report_progress(seconds)  # send a progress update
```

This loop has no upper limit, so add a maximum wait time. Otherwise, if the work never finishes, the tool keeps sending updates and Claude Code could wait for hours.